An HTTP 400 response to an attempt to cancel a Message Batch on the Claude API can be examined further by reading `error.details.error_code` in the body. Besides the general HTTP errors that any method may return, the cancel endpoint has two codes of this kind, and they share status 400, so the status alone does not tell them apart. One is `organization_on_hold` and the other is `claude_code_key_creator_not_member`.